The Python SDK's thread helper has two calls. `client.beta.messages.thread(...)` accepts the same fields as a Messages request and sends no request. `thread.send(...)` sends a single turn of a message thread, the Claude Messages API beta that holds a conversation on the server: the first call creates the thread and later calls continue it. Each call returns a message, and the reply is read from its `content` blocks of type `text`.

```python
import anthropic

client = anthropic.Anthropic()

thread = client.beta.messages.thread(
    model="claude-opus-5-6",
    max_tokens=1024,
    system="You are a chess tutor.",
)

thread.send({"role": "user", "content": "I want to learn an opening."})
reply = thread.send({"role": "user", "content": "Which one suits a beginner?"})

for block in reply.content:
    if block.type == "text":
        print(block.text)
```